A team lead at an events company notices two oddities in his weekly report. A rep's "sent to sequence" number is lower than her count of send actions, and her last action date falls outside the week he asked about.

Both follow from the manager-report skill in the Common Room plugin (Anthropic's knowledge-work-plugins repository). It counts sequence sends with `records` by `["rep"]` and this filter:

```
filters.repMetrics: ["recordsAddedToSep"]
```

It also sets `sepDestinations` to the sequence destinations, the ones named `addTo…Sequence`. The results are distinct contacts, so they are lower than an `actions` count.

The date has a separate explanation. The per-rep results list `lastActiveAt`, the latest page view, and `lastActionedAt`, the latest action, and neither value is limited to the query window.